The first sign-in creates your Claude Console user on the spot, through just-in-time provisioning, when your organization is on Claude Platform on AWS. You arrive at `platform.claude.com` by a redirect from the AWS Console, which issues a JWT after you pick **Admin** or **Developer** on the service page and click **Sign in**. This federated flow starts with assuming an IAM role, and the permission that role must carry is `aws-external-anthropic:AssumeConsole`.